**`storage_profile_mismatch`**

`storage_profile_mismatch` is an HTTP 400 error from the Claude platform's Workspaces API, returned when a Workspace's storage and its user profile don't match. The Workspace and its storage must have the same user profile, or both have none. The details object, `StorageProfileMismatchErrorDetails`, includes a `field` string that names the storage setting that doesn't match the Workspace's user profile.

```
error_code: "storage_profile_mismatch"
field: string
```